**If rewriting old tool results in my own code is off limits on Claude Fable 5.2, how do I keep a long session from growing forever?**

Use server-side compaction. Claude Fable 5.2 is a model with preserved thinking, where an application's edit to an earlier turn invalidates the thinking blocks after it. Compaction performed on the server does not count as rewriting a tool result, and neither does server-side context editing.

Compaction does not remove every failure case. Turns that you keep after the compaction's summary follow their own rules about when to send their thinking back and when to remove it, and the request can still fail. Check the Claude API's guidance on compaction and preserved thinking before deciding how to handle those turns.